"Answers now take half the time" is the headline a contractor plans for his client, a language-practice app built on the Claude API. The claim describes a setup that combines several changes costing nothing extra with one setting that raises the cost per task. His slide shows only that setup.

This is a known failure mode in Claude API latency work, called leading with the paid lever, a lever being any change that might shorten the wait. A faster, dearer configuration shown alone conceals what the other changes achieved.

The slide should open with two results side by side: the best at no more than today's cost, and the best within the client's cost limit. Each lists seconds, quality, cost per task and the number of runs behind it. The gap between them is what the extra dollars buy. He recommends one, and the client decides.